**Which Settings field holds the Cowork brief**

To give Claude Cowork a brief that applies across all sessions, a user needs the right field in Claude's Settings, and searching there for "instructions" brings it up. What to choose depends on the results. When two fields appear and one is labeled **Global instructions**, Cowork tasks should get their brief from that field. Otherwise the user selects **Instructions for Claude**. In both cases the last step is to type the brief and save, which puts the user's global instructions in place.